**Don't put both IDs under one operator**

Writing the condition that keeps an Anthropic CMEK (customer-managed encryption key) on AWS KMS to listed workspaces means splitting the two encryption context checks across separate operators:

```json
"Condition": {
  "StringEquals": {
    "kms:EncryptionContext:anthropic:org_uuid": ["<ORGANIZATION_UUID>"]
  },
  "StringEqualsIfExists": {
    "kms:EncryptionContext:anthropic:compartment_uuid": ["<COMPARTMENT_UUID>"]
  }
}
```

In this `AllowAnthropicCMEKCrypto` statement, the organization ID sits under plain `StringEquals`, while the workspace compartment IDs sit under `StringEqualsIfExists`.